**Claude Code billing on cloud providers**

Amazon Bedrock, Google Cloud's Agent Platform, and Microsoft Foundry bill Claude Code usage per token to your cloud account. Spend controls for that usage live in the cloud provider's own billing console. Claude Code does not send metrics from your cloud back to Anthropic, which has a reporting consequence: neither the Claude Code analytics dashboards nor the Claude Code Analytics API covers usage on these three providers.